**Q: What exactly is the MCP Server Card Working Group supposed to produce definitions for?**

Three things, according to its charter. First, it defines what counts as a Model Context Protocol (MCP) Server Card. Second, it defines the standardized document format that every Server Card must follow. Third, it defines how a client discovers the Server Card that belongs to a given server. So if you are building an MCP client and wondering who decides where you look for a server's card and what shape the document has once you find it, both questions belong to this Working Group, along with the underlying question of what a Server Card is.